Inference hooks, Anthropic's inline data loss prevention feature for Claude Enterprise, includes three options meant to simplify rollout: shadow mode, which always allows content; role-based exclusions; and percentage-based rollouts. Organizations can also customize failure-policy tolerance, timeouts and other settings so that the feature matches their risk tolerance. Anthropic described these controls when it released the beta on August 5, 2026.